**Q: What fields can I rely on in a Claude Code Elicitation hook's input, and which might be missing?**

An `Elicitation` hook runs when an MCP server asks for user input mid-task. On top of the common input fields such as `session_id`, `transcript_path`, `cwd` and `hook_event_name`, it gets `mcp_server_name`, naming the server that made the request, and `message`, for example `"Please provide your username"`. Four further fields are optional: `mode`, `url`, `elicitation_id` and `requested_schema`. Check that each is present before reading it. A form-mode request, the most common kind, shows `"mode": "form"` with a `requested_schema`, while a URL-mode request for browser-based authentication shows `"mode": "url"` with a `url`.